**Checking model and platform before relying on thinking after a summary**

To have the API summarize older messages while recent thinking blocks remain valid, confirm the model and the platform. Five platforms offer it, each in beta: Microsoft Foundry, Claude Models on Google Cloud (Google managed), Claude Platform on AWS, Amazon Bedrock and the Claude API. The model must be `claude-haiku-5-5`, `claude-sonnet-5-5`, `claude-sonnet-5-6`, `claude-opus-5-5`, `claude-opus-5-6`, `claude-mythos-5-1`, `claude-mythos-5-2`, `claude-fable-5-1` or `claude-fable-5-2`. The feature is compaction with preserved thinking, and its beta header is `compact-2026-09-04`.